**Spec bugs and generator bugs in anthropic-sdk-typescript**

A spec bug, in the CLAUDE.md of anthropics/anthropic-sdk-typescript, is a real response that the generated types can't represent: a missing field, an unknown enum member or a nullability mismatch. A generator bug is broken generated plumbing, meaning request building, retries, SSE decoding or serialization. Generator-owned behavior is to be fixed in the generator or the spec. If a local patch has to land first, the PR says that the real fix is upstream.